An apartment-management chatbot resends the same long tenant handbook with each question. After enabling prompt caching, which lets the Claude API reuse a repeated request prefix, the developer has been timing replies with a stopwatch to guess whether it works. The response reports it directly, in three counters on `response.usage` in the Python SDK:

```python
print(response.usage.cache_creation_input_tokens)  # written to the cache
print(response.usage.cache_read_input_tokens)      # served from the cache
print(response.usage.input_tokens)                 # uncached
```

Each counter has its own price. Tokens written to the cache cost about 1.25x, uncached tokens cost the full rate, and tokens read from the cache cost a reduced rate that differs by model. A nonzero `cache_read_input_tokens` on a repeated handbook request is the evidence of a cache hit.